**Q: ALL Accor plugin for Claude: three tools, correct? Which ones?**

Correct. The Claude marketplace listing for ALL Accor, the plugin for searching and booking Accor hotels, names exactly three tools:

```
search_best_hotel_rates
search_hotel_by_name
get_hotel_offers
```

The listing gives only the names of these tools. It describes the plugin's abilities separately, in ordinary prose: users can ask for a kind of stay, compare options, name a specific hotel, see which rooms are available for their dates, and book on ALL.com.